Tokens that Microsoft Entra issued for some other application should not be exchangeable for Claude API access. An Anthropic Workload Identity Federation rule rejects them when it is pinned to the exact `aud` value from your decoded token. That value depends on the token version: the identifier URI passed as `resource` (such as `api://<APP_ID>`) in v1.0, and the audience app registration's client ID in v2.0. A value that differs from the token's `aud` makes the exchange fail. The rule field that holds it is `audience`.